**Design review: Claude buttons for the Example connector**

Example is a remote MCP connector with a Verified listing. Its team is adding Claude as a sign-in option, which is in beta, and has sent mockups of its authorization server's pages for review.

**Coverage.** The mockups show a Claude button on the login page and another on a page for requests with `idp_hint=claude`, the parameter that Claude sends when someone chooses to sign in with Claude. These are the two places where an authorization server can show the button. The first is required and the second is optional. Both are approved in principle.

**The `idp_hint=claude` page.** The team wants newcomers to see Example's site before Claude's approval page, which is the purpose of this page. The draft repeats the whole login form and omits the product name. Change it to one Claude button plus the name Example.

**Wording.** The login mockup reads "Log in with Claude", which is one of the available phrases. The second mockup reads "Get started via Claude", which is not. Either button can say "Sign in with Claude", "Sign up with Claude", "Continue with Claude", "Log in with Claude", "Link your Claude account" or "Link your Claude identity". "Continue with Claude" would match the choice that the person just made in Claude's **How do you want to sign in?** dialog box.

**Appearance.** One mockup recolors the button in Example's brand green and drops the logo. The Claude button comes in two versions, light and dark, and each shows the Claude logo ahead of the words. Replace the green button with one of those.

**Requested changes.**

* Reduce the optional page to a single Claude button and the product name.
* Swap the unlisted phrase for one of the six.
* Use the light or the dark button.